**Q: Linked billing spend limit screen: is there a suggested amount filled in? Can customers type $49.99?**

No to both. On the **Set a monthly spend limit** screen of the approval page for Linked billing (beta, Claude Platform OAuth), the amount field starts empty. The number that goes there is your app's spend cap, the most your app can bill that customer each month, and it's entered in whole US dollars. A customer could enter 50, but not 49.99.

Entering an amount is one of two choices. The other is to click **Continue without a limit** and then confirm. If your onboarding material recommends a figure, give it as a whole-dollar amount that the customer types in.